# Decision guide: Claude Code search problems on a Windows machine

Two different search problems can affect Claude Code on a Windows computer, and each has its own fix. Match your symptom to one of the cases below.

**Case 1: the Search tool or `@file` mentions aren't finding files.** Suspect `ripgrep`, the search program that Claude Code bundles, because the bundled binary may not run on your system. On Windows, install a system copy from PowerShell:

```powershell
winget install BurntSushi.ripgrep.MSVC
```

After that, set `USE_BUILTIN_RIPGREP` to `0` so that Claude Code uses the installed copy.

**Case 2: you run Claude Code through WSL (Windows Subsystem for Linux), and searches are slow or return fewer matches than expected.** The cause may be disk read performance penalties from working across file systems on WSL. Check the path of your project, then choose:

| Situation | What to do |
| :- | :- |
| The project is under `/mnt/c/` (the Windows file system) and you can relocate it | Move it to the Linux file system under `/home/` |
| You don't need to run Claude Code through WSL | Consider running Claude Code natively on Windows, for better file system performance |

Replacing `ripgrep` targets a binary that won't run. Moving the project or leaving WSL targets slow disk reads across file systems.